**Memory-level `delete` in Python, Ruby, Java, PHP and Rust**

The memory-level `delete` call prunes one stale or redundant entry from a Claude Managed Agents memory store (beta). It sends `DELETE /v1/memory_stores/{memory_store_id}/memories/{memory_id}`, and its spelling varies by SDK:

| Language | Method |
| --- | --- |
| Python, Ruby | `client.beta.memory_stores.memories.delete()` |
| Java | `client.beta().memoryStores().memories().delete()` |
| PHP | `$client->beta->memoryStores->memories->delete()` |
| Rust | `client.beta().memory_stores().memories().delete()` |

The deleted memory's versions are not removed by this call.